`stop_details.explanation` holds the reason for a Claude API refusal when its fallback credit token (beta) can continue the response, leaving `content` with nothing but the model's output. Prepare that `content` for the retry in this order:

1. Drop every client `tool_use` block lacking a `tool_result`.
2. Drop a `fallback` block left by an earlier server-side fallback, or keep it by sending a `server-side-fallback` beta, which the block requires.
3. Strip trailing whitespace from the last block if it is `text`.